"Direct invocation" is a short rule in the content-strategy skill of Anthropic's Small Business plugin, published in the GitHub repository anthropics/knowledge-work-plugins. The skill analyzes sales data and produces a prioritized 30-day content brief. Its instruction to Claude reads: "If the owner asks for a sales brief, run this and return the brief. Don't route them anywhere." A direct request for the brief is answered by running the skill itself.